**Explicit state handles and resumption (SEP-2567)**

An explicit state handle is a server-minted identifier, such as a `basket_id`, returned in a Model Context Protocol (MCP) tool result. SEP-2567 (created 2026-03-11) points out that this makes the handle part of the chat transcript, so any client that persists its chats, which is most of them, persists the handle automatically. When the conversation is reopened after an app restart, a page reload, or on a different device, the model sees the handle again with no additional resumption machinery.